**Q: I'm writing a handler for `read_page` calls from the browser toolset. Am I right that none of its inputs are required, so an empty object is valid?**

Yes. In the Claude Platform's beta Messages API, `BetaBrowserReadPageInput` has four parameters, and each is optional and nullable: `depth`, `filter`, `ref` and `tab_id`. `depth` is a number that limits how deep the accessibility tree goes, `filter` chooses which elements appear, `ref` is a string naming an element whose subtree should be read, and `tab_id` is a string naming the tab. With all four omitted, `read_page` reads the active tab from the page root, includes every visible element, and uses a maximum depth of 15. A handler should accept both a missing key and a null value for each parameter.